`GATED` lists the members (actions) that need a person's answer in Anthropic's example `confirm` callable for the beta browser toolset, shown here in Python:

```python
GATED = {"javascript_exec", "file_upload"}

# inside confirm(context)
name = context.member
if name not in GATED:
    return True
question = f"Allow {name} on {where}?\n{detail}"
```

`where` is the escaped page URL and `detail` the escaped input. The question goes to `ask_user()` (TypeScript: `askUser()`), which you write. Since only names are compared, a `navigate` to a `javascript:` URL would be approved. The driver must refuse those URLs, as the example's URL policy does.